**How to watch the sign-in and configuration of unattended Claude Code runs (version 2.1.318)**

Unattended runs of Claude Code are those made with `claude -p` or from SDK apps. Version 2.1.318 added ways to see when a stored claude.ai sign-in ends and improved how configuration files are treated.

1. **Look up the end date directly.** Run the status command and read the `loginExpiresAt` field, which holds the date that the stored claude.ai sign-in ends.

```bash
claude auth status
```

2. **Read it from JSON results.** When `claude -p` returns JSON, the same date appears under a different name, `credential_expires_at`.

3. **Keep stderr for text runs.** With text output, `claude -p` prints a one-line warning on stderr. The warning starts 10 days before the stored sign-in ends.

4. **Expect fewer writes to the configuration file.** Since 2.1.318, unattended runs no longer rewrite `~/.claude.json` on every run when nothing in it changed.

5. **Know what improved on network storage.** On shared network home directories, `~/.claude.json`, settings files and the stored login survive saves better. They are less often deleted, briefly emptied, or replaced by a near-empty or older copy. The changelog says "less often", so these failures are reduced and not ruled out. Sessions on network file systems also look again when the configuration file is wrongly reported as missing, and as a result fewer of them start without your MCP servers and trusted folders.